A special education specialist is preparing an addition to Anthropic's k12-teacher-skills repository. He wrote it himself, but it refers to a reading program whose name he knows is trademarked. A colleague has also asked him to pass along a worksheet she wrote.

Section 5 of the k12-teacher-skills Individual Contributor License Agreement (CLA), version 2.2, covers original creation. A Contributor represents that each Contribution is their own original creation. They also represent that their submissions include complete details of any third-party license or other restriction, including but not limited to related patents and trademarks, that they are personally aware of and that is associated with any part of their Contributions. The specialist should therefore include the details of the trademark restriction he knows about. The colleague's worksheet is not his creation, and the CLA handles submissions on behalf of others in section 7.